**I expected seven daily lines for my key's tier breakdown but got one line per tier. What does this call return?**

```python
client.beta.organization.analytics.usage.list(
    starting_at="2026-09-01T00:00:00Z",
    ending_at="2026-09-08T00:00:00Z",
    workspace_ids=["wrkspc_01JwQvzr7rXLA5AGx3HKfFUJ"],
    api_key_ids=["apikey_01Rj2N8SVvo6BePZj99NhmiT"],
    group_by=["service_tier"],
)
```

That Python call to the beta Usage and Cost Analytics API narrows usage to one workspace and one API key, then returns a single row for each service tier that covers the entire week. Read the tier from `row.group.service_tier` and the count from `row.usage.total_tokens`. Daily rows need `time_bucket_width` set to `1d`. To aim the query at a different key or workspace, get the `apikey_...` and `wrkspc_...` IDs from the List API Keys and List Workspaces endpoints or from the Claude Console.